**End to end, how do I have Claude analyze a CSV and give me a chart?**

Hi! I've got a spreadsheet export of subscriber data and I'd love Claude to crunch it with real code and make a plot. What's the overall flow on the Anthropic API?

Combine the Files API, which stores uploaded files under an ID, with the code execution tool, which lets Claude run Python in an isolated container. The typical workflow is:

1. Upload your data file, such as a CSV, using the Files API.
2. Put a container upload block with the file ID in your message.
3. Ask Claude to analyze the data.
4. Claude writes and executes code to process the file.
5. Claude can generate outputs, such as plots, that you download.